An IT administrator, Rafael, wants test connections to his company's MCP servers to go through the corporate identity provider (IdP) without an interactive login each time. In the MCP Inspector web client this is **Enterprise-Managed Authorization**, and setting it up takes two steps.

First, he opens **Client settings** in the header and fills in the three fields of that section: the IdP's **Issuer**, the **IdP Client ID** and the **IdP Client Secret**. These are install-level values shared by all servers, and the secret goes to the Inspector's secret store.

Second, each server has to opt in. Rafael opens a server's own **OAuth Settings**, inside Server Settings, and turns on **Enterprise-managed authorization** there, which routes that connection through the IdP. If he fills in the IdP fields and stops, no server has yet opted in.